**Bundle repository lists filled in claude.ai**

A Bundle repository list filled in claude.ai can be longer than the 1,000 entries that the Claude Tag API allows for additions. The API, in beta and limited to Claude Enterprise organizations, still works with such a list in three ways: you can read it, send it back, and remove entries from it. Adding is the restricted operation. A request that adds an entry must also bring that list down to 1,000, and both changes have to arrive in the same request.